Ingrid runs Claude Code on a lab workstation using an API key. She wants to continue a session from her phone during lunch, with file edits going through unprompted, but she can't get the remote connection working.

The feature she needs is Claude Code Remote Control, where a session runs on the local machine and she operates it from claude.ai/code or the Claude mobile app. Her sign-in method is the obstacle: the machine running the session must be signed in with her claude.ai account, and API keys aren't supported.

After signing the workstation in with that account, Ingrid can choose the starting permission mode, which sets what Claude may do without asking, as she launches the local session:

```bash
claude remote-control --permission-mode acceptEdits
```

In `acceptEdits`, Claude creates and edits files in her working directory without prompting.